A retailer generates product descriptions at scale and was satisfied with the quality it got from Claude Fable 5. The question for the upgrade to Claude Fable 5.1 is whether the same quality can be had for less money.

Effort, the setting that trades intelligence against latency and cost, offers a way. Claude Fable 5.1 improves on Claude Fable 5 across effort levels, with the largest gains at the higher settings. At `medium`, Claude Fable 5.1 roughly matches Claude Fable 5's results at lower cost.

So the retailer's developer starts from the default, `high`, and runs the catalog evals at `medium` and `low` too. Wherever those evals show quality holding, the pipeline steps down to the lower level. For a harder job in the same shop, where extra capability matters most, the higher settings are where Claude Fable 5.1 pulls furthest ahead of Claude Fable 5.